A freight broker blocks contractors from certain internal tools with rules keyed on the address of the sign-in provider. The team is moving that provider from HTTP to HTTPS, which self-hosted Claude Managed Agents requires when upgrading from 0.17.0 or earlier. The risk is a block that vanishes with no error: a deny rule that matches only the old URL quietly ceases to apply.

Before switching the issuer, the team adds the HTTPS URL to each rule in its other services that matches the issuer's URL. Four places need a search:

* The rules and grants in its own authorization service
* Rules that test the `actor_iss` claim of agent tokens
* Rules on any header filled with `from: creator_issuer`
* Rules on `principal.issuer` in callback requests for short-lived tokens